An author naming a Model Context Protocol (MCP) tool can build the name from ASCII letters in either case (A-Z, a-z) and the digits 0-9, plus four punctuation marks: the underscore (`_`), the dash (`-`), the dot (`.`) and the forward slash (`/`). That list is the allowed character set in SEP-986, the Final proposal created on 2025-07-16. Since SEP-986 omits changes made after finalization, the author should confirm the set against the current MCP specification and changelog.